How many trust roots can one private connection carry? A developer at a wholesale bakery needs the number for a capacity spreadsheet. The bakery's order-planning MCP server is reached from claude.ai through an MCP tunnel in Claude Enterprise, and his draft has one row per regional cluster, each with a fresh certificate authority (CA).

The ceiling is two. A Claude Enterprise MCP tunnel holds at most two CAs at a time, however many clusters or hosts serve it. The limit matters as soon as installs multiply, because each install of the tunnel stack with a setup token adds a CA. The spreadsheet should therefore count CAs per tunnel, with a total of two or fewer. To keep space for a CA replacement, he plans for the clusters to share the bakery's own CA. An added Docker Compose host already uses the first host's server certificate and CA.